**I heard Trail of Bits applies Claude to finding vulnerabilities in code. Is that right?**

That's correct, going by the company's listing in Powered by Claude, Anthropic's curated directory of businesses that use Claude. Trail of Bits says there that it "uses Claude to enhance program analysis for security and vulnerability research in source code." The object of the work is source code, and Claude's stated role is to strengthen the analysis performed on it. The directory files Trail of Bits under three categories: Cybersecurity, Data and analytics, and Coding tools.